**Federation variables are set, but my client seems to ignore them**

*The CI image still has an old API key in its environment. Could that be it? Trying to use an `org:admin` federation rule with the Anthropic SDK.*

It could. Both `ANTHROPIC_API_KEY` and `ANTHROPIC_AUTH_TOKEN` take precedence over Workload Identity Federation, so unset them. Construct the SDK client with no arguments and give it this environment:

```bash
export ANTHROPIC_FEDERATION_RULE_ID=fdrl_...
export ANTHROPIC_ORGANIZATION_ID=00000000-0000-0000-0000-000000000000
export ANTHROPIC_SERVICE_ACCOUNT_ID=svac_...
export ANTHROPIC_IDENTITY_TOKEN_FILE=/path/to/jwt
unset ANTHROPIC_API_KEY ANTHROPIC_AUTH_TOKEN
```

The rule ID is your `org:admin` rule, and the service account ID is that rule's target. `ANTHROPIC_IDENTITY_TOKEN` can stand in for the file variable. You need `ANTHROPIC_WORKSPACE_ID` only when the rule is enabled for all workspaces or for more than one.